Both the profit and loss statement (P&L) and the tax return change depending on whether a piece of equipment is booked as an expense or as a fixed asset. The dividing line is the owner's capitalization threshold: equipment costing more than that belongs in fixed assets. Claude should ask the owner for the figure a single time and then retain it, according to the coding rules in the ap-processor skill of Anthropic's small-business plugin.